How much worse may the answers get? The maintainer of a Claude-powered gardening Q&A bot never asked that before swapping models, and he is now staring at a slightly lower score and talking himself into accepting it.

The quality-band gate exists for this question. It is one of three adoption gates, with cost margin and mechanism, in an eval-driven cost-reduction search. It passes when the candidate's held-out score lands within a named band of the incumbent's score, the incumbent being the configuration already in use. The band has to be stated before the run.

Held-out matters too: a split whose score picks winners each round is a selection set, whatever its label. The maintainer repeats the unchanged configuration to learn how large noise is, writes down a band, for example two points, and then evaluates the swap on held-out cases.